**Add plugins** is the menu item that opens the plugin browser in the Claude desktop app's **Code** tab, in a local or SSH session. Click **+** next to the prompt box to find it. If the menu shows **Plugins** instead, select that and then **Browse plugins**; if **Browse plugins** is missing, select **Manage plugins**. In the browser, select the plugin and choose a scope: your user account, this project, or local-only.